A technical writer, Tomasz, scripts an audit of a large help site and wants the conversation shrunk whenever a request passes 100,000 input tokens. He has started adding a flag variable so that the summary step can't trigger a second summary.

The flag is unnecessary. The tool runner in the Anthropic Python SDK supports compaction, which replaces earlier messages with a summary, under the `compact-2026-09-04` beta that he must pass himself. A plain threshold check in the loop is enough:

```py
runner = client.beta.messages.tool_runner(
    max_tokens=1024,
    model="claude-sonnet-5-6",
    betas=["compact-2026-09-04"],
    tools=[search_docs],
    messages=[{"role": "user", "content": "Find every page that mentions rate limits."}],
)
for message in runner:
    if message.usage.input_tokens > 100_000:
        runner.compact_before_next_turn()
```

The runner yields the compaction response like any other message. Calling `compact_before_next_turn()` while handling that message does nothing, so the threshold doesn't compact twice.